**Deployment through MCP in Claude Code**

MCP (Model Context Protocol) servers let Claude Code treat deploy, status, and rollback as tools scoped per environment. The agent's deployment powers then become an allowlist instead of a shell script holding credentials. One detail shapes the design: a rule allowing an MCP tool identifies the server and the tool, but not the arguments passed to it. For that reason each environment gets its own server, such as `deploy-dev`, `deploy-staging`, and `deploy-prod`, so an allowlist can distinguish staging from production.